`tres-rollup-review`, the skill in the TRES Finance plugin for Claude Code that measures the impact of rollup rules, requires the TRES Finance MCP connector. All of its GraphQL runs through that connector's `execute` tool. Its instructions require camelCase, never snake_case, for every variable key and nested input field. The rule JSON follows a different convention when it is stored or returned: it uses snake_case. A value that appears as `min_amount` in a stored rule is therefore written `minAmount` when sent as input.